Claude Mythos models are absent from the browser use tool's supported models on Claude Platform on AWS. The tool, which lets Claude navigate and act on webpages in a browser your application runs, is available there through the Messages API, but only Fable, Opus, Sonnet, and Haiku models are listed. The gap covers every Mythos version: Claude Mythos 5.2, Claude Mythos 5.1, and Claude Mythos 5.